**32 MiB for published pages and files**

32 MiB became the largest size for a page or file published from Claude Code on December 17, 2026, replacing the previous ceiling of 23 MiB. A 30 MiB file, for example, was over the old limit but fits under the new one. Version 2.1.352 made the change, and it applies to the Artifact tool.